Marta freelances as a web developer and hosts a dozen client projects on Hostinger. During a working day she keeps leaving her code to push a site live, fix a domain setting or look at a server, and she wants to handle that work from the place where she writes code.

Hostinger Connector addresses this. It is a plugin listed in the Claude marketplace, and it lets users deploy, manage and monitor their Hostinger services directly from Claude Code. With the plugin in place, Marta can ship sites and apps, manage domains and DNS, run WordPress and operate VPS (virtual private server) machines without leaving her coding environment. She describes the job to Claude in ordinary words, for example "deploy my static site to Hostinger", and Claude picks the right tool or deployment skill.